A suggested follow-up can be a slash command, written as `/skill arguments`, but only when the session actually has that command; a suggestion that names a missing one is discarded. To make this possible, the forked session that proposes prompts is told which skills and slash commands exist, whether they come from plugins, the user or MCP, and what their descriptions say. The next-steps plugin gathers that information with `$.command.list` and adds it to the fork's question.